**Question:** I call `baggage.set_baggage("user.id", ...)` in my Python app before a Claude request. What's the complete pattern, including cleanup?

**Answer:** Attach the baggage to the OpenTelemetry context, make the Anthropic SDK call in a `try` block, and detach in `finally` so cleanup happens even if the call raises:

```python
from anthropic import Anthropic
from opentelemetry import baggage, context

client = Anthropic()

token = context.attach(baggage.set_baggage("user.id", "4f2a"))
try:
    message = client.messages.create(
        model="claude-opus-5-6",
        max_tokens=1024,
        messages=[{"role": "user", "content": "Summarize my order history"}],
    )
finally:
    context.detach(token)
```

Baggage is a set of key-value pairs sent in the W3C `baggage` header, and this entry sets `user.id` on the request's Claude API spans. Keep the ID opaque, because the API drops one that contains an email address.